A platform administrator, Ben, needs every request from his team's agents to carry extra HTTP headers, such as a team tag that his script works out at run time. He has been considering a small proxy whose only job would be to attach them.

The Claude Agent SDK for TypeScript added a setting for this in release 0.3.341: `customHeadersHelper`. Its value is a command that prints HTTP headers as JSON. Those headers are added to model requests and to requests to a Claude apps gateway.

Ben points `customHeadersHelper` at his script and makes sure that the script's output is the headers in JSON. The headers then go out on both kinds of request, so he doesn't need the extra proxy for them.